Andrew McNamara, Vice-President & Head of Machine Learning at Shopify, called resiliency and uptime critical for Sidekick, Shopify's AI-enabled commerce assistant built with Claude on Google Cloud. In Anthropic's Shopify case study he said: "If we're delaying a merchant's first sale because Sidekick isn't there for them, we take that very seriously."